**Giving the Claude apps gateway a Bedrock role on EKS, ECS, or EC2**

*We'll run the Claude apps gateway on EKS now and maybe ECS later. How does it get Bedrock credentials with no static keys?*

On EKS, use IRSA, which ties an IAM role to a service account. Create an IAM role with the Bedrock policy (`bedrock:InvokeModel`, `bedrock:InvokeModelWithResponseStream`, and `bedrock:CountTokens`) and a trust policy for your cluster's OIDC provider, scoped to the gateway's service account. Then annotate that service account:

```yaml
eks.amazonaws.com/role-arn: arn:aws:iam::<acct>:role/claude-gateway
```

On ECS, attach the IAM role to the task definition, and on EC2, attach it to the instance profile. In every case, leave `auth: {}` on the `provider: bedrock` upstream in `gateway.yaml`. The empty block uses the AWS SDK's default credential chain, which picks up the role.